**Nobody on my team paused our deployment, but it's paused. What can cause that?**

The platform can pause it for you. In Claude Managed Agents (beta, header `managed-agents-2026-04-01`), a scheduled deployment creates a session on each cron firing. If that creation hits an unrecoverable error, such as `environment_archived_error`, `vault_archived_error` or `vault_not_found_error`, the trigger records a failed run and pauses the deployment.

Read `paused_reason.error.type` on the deployment. It mirrors the `error.type` of the failed run, so it tells you which kind of resource is at fault. From there, either fix the referenced environment or vault, or update the deployment to use a different one. Then unpause it, with `client.beta.deployments.unpause(id)` in the Python SDK or `POST /v1/deployments/{deployment_id}/unpause` over HTTP.